**Decision guide: Pydantic, Zod or a raw schema for Claude structured outputs**

Structured outputs in the Claude API hold a response to a JSON schema, but some schema features are unsupported: recursive schemas, numerical constraints (`minimum`, `maximum`, `multipleOf`), string constraints (`minLength`, `maxLength`) and complex array constraints. How you define the schema determines who deals with unsupported constraints.

**Choose a Pydantic model or a Zod schema if the data has such constraints.** The Claude Python SDK (for Pydantic) and TypeScript SDK (for Zod) take unsupported constraints out of the schema sent to the API and validate them on the client. A rating field with a `maximum` is therefore checked by the SDK in your application.

**Choose a raw schema if you want to send exactly what you wrote.** A raw schema in `output_config` is passed along unchanged, with no automatic removal.

**Prefer `client.messages.parse()` for the call.** It is the recommended method and validates responses against your schema automatically. A direct `messages.create()` call takes `output_config: {format: {...}}`. You may see `output_format` on `.parse()` and some other SDK methods; that is a convenience, while `output_config.format` is the canonical API-level parameter.

**Avoid open-ended dictionaries in typed models.** Both SDKs turn `dict[str, float]` or `z.record()` into a keyless object, which silently returns as `{}`. With known keys, list them as fields. With unknown keys, use an array whose items have this shape:

```json
{"key": "apples", "value": 1.5}
```